**How to build an educator's context document for AI**

A context document is a short, reusable document that gives AI context about you. In Claude Academy's AI Fluency for K-12 Educators course, you create it early, then reuse and expand it throughout the course as you learn how you want to use AI in your practice. The exercise has four steps.

1. **Write down your values.** Spend about 5 minutes in your own notes. Record what you most want students to become because of your teaching, such as independent thinkers, collaborators, ethical decision-makers or confident learners. Add your most ambitious goal for your classroom, which of those goals careless AI use could undermine, and one way AI might free up your time for higher-impact work.
2. **Let AI interview you.** Open a conversation, say that you are an educator building a context document for future AI collaborations, and share your notes. Ask the AI to interview you about your role, your students, your constraints, your goals and the values you want guiding your AI use. Keep the exchange conversational, and do not include any student-identifying details.
3. **Ask for a synthesis.** Have the AI produce a short, reusable document that leads with your core values and continues with your role, students and goals. Review it, fix what is wrong, and save it where you will find it again.
4. **Tag it to the 4Ds.** The 4Ds are the four competencies of the AI Fluency Framework: Delegation, Description, Discernment and Diligence. Skim the finished document and mark which of your values, concerns or goals map to each one.